**Two ways to run out: context window and server time**

A Claude Messages API response can be cut short by something other than the `max_tokens` value in the request. Two stop reasons report such cases, and both call for treating the output as truncated.

| | `model_context_window_exceeded` | `server_timeout` |
| --- | --- | --- |
| Limit reached | The model's context window | The API's server timeout (the request ends at or before it) |
| Who can receive it | Claude 4.5 and later models; earlier models only with the `model-context-window-exceeded-2025-08-26` beta header | Only requests that enable Resumable Messages (beta) |
| State of the output | Valid, but limited by the window | `content` holds only the complete blocks |

The first value appears when the context window fills before `max_tokens` is reached. Its benefit is that a developer can ask for the maximum possible tokens without knowing the exact size of the input. In the Anthropic Python SDK, a separate constraint applies to that large request: values of `max_tokens` above about 21k require streaming. A non-streaming call therefore stays at a figure such as `max_tokens=20000`.

The second value belongs to Resumable Messages, the beta feature that lets a single turn span several requests. What follows a `server_timeout` depends on `stop_details.resumption`. If its `type` is `available`, the object contains a token, and the application resumes the turn with it. With any other type, the response has no token to resume from.

A request that enables Resumable Messages also follows that feature's procedure for `model_context_window_exceeded`. For other requests, one simple option is to keep the text and append a notice telling the reader that it is incomplete.